Each programming language in Anthropic's legal summarization examples gets its own tool for turning a PDF agreement into text that Claude can summarize. A Java developer following along uses `org.apache.pdfbox:pdfbox`, and a Go developer uses `github.com/ledongthuc/pdf`. Rust code relies on `pdf-extract`, PHP on `smalot/pdfparser`, and Ruby on `pdf-reader`. In C# the choice is `PdfPig`, in TypeScript it is `pdf-parse`, and in Python it is `pypdf`.